**One number stays put while two trade places**

Compare the Claude Messages API responses to an initial and a follow-up question about a document held in a system message marked for prompt caching. The uncached input figure, `input_tokens`, reflects just the user message both times. What changes, as long as the follow-up arrives within the cache lifetime, is that nothing more gets written, so `cache_creation_input_tokens` shows 0, and the full system message is served from the cache and counted in `cache_read_input_tokens`.